**Q: Does the claude-for-legal wage-hour-qa skill write a formal memo, and can I reuse its answer for employees elsewhere?**

No on both counts. In Anthropic's employment-legal plugin, the skill's output is conversational Q&A, not a memo. It opens with the jurisdiction's researched rule in one paragraph, with a pinpoint cite and a note on currency. A flag follows if the call is close or the law is shifting. Then comes one line if the answer differs in other jurisdictions of the footprint (the states and countries where the company has employees), noting whether the differences are material.

The answer applies only to the jurisdiction identified. The skill explains that wage-hour rules, exemption thresholds and final-pay timing vary materially by state and country, and many index or change year over year.